An owner who prefers reports in Canva gets a fresh Canva Doc on every run, made through the Canva connector, named with the date, and with lists in place of tables. One who prefers Notion gets a page created through its connector in a named destination, with nothing overwritten. DOCX and markdown files are also options. When the Notion or Canva connection is missing, Claude produces the visual artifact, an HTML page, and explains that the missing connection is the reason. The XLSX is still delivered. These rules come from report-builder, a skill in Anthropic's Small Business plugin.